A climbing-gym membership app keeps Claude's GitHub access in a YAML file last edited in winter, and a new hire wants to reapply it unchanged. Several repositories have been renamed since then.

The file feeds Update Bundle Repositories in the Claude Tag API (beta, for Claude Enterprise organizations only). A Bundle grants access and attaches to a Slack channel or workspace. When a saved list holds a name that has changed on GitHub, the API refuses that former name, so most stale entries surface as errors.

The exceptions carry the risk. If something else has taken the former name, the API accepts it in some cases, for example when the original repository was deleted or transferred, and the request can then grant access to a different repository. The new hire should call Get Bundle Repositories first, since it returns GitHub's current names, and correct the file against it.